A message can end up in a Claude Tag transcript again even after the session that held it was deleted. Slack keeps its messages and files, and the next mention of Claude in that thread opens a fresh session that rereads the thread, Claude's previous replies included. Removing the message in Slack first keeps it out. This applies to sessions deleted with the Compliance API's beta delete endpoint, which requires the Enterprise plan and the API enabled.